**Switch on the SSE `event:` line or on the JSON `type`?**

*Reading a raw Claude Messages API stream for the first time. Both seem to say the same thing. Also, how do I work out which slot of the finished message a block belongs in?*

Either works, because they match. Every server-sent event has an SSE event name, such as `event: message_stop`, and its JSON data repeats that name in a `type` field:

```sse
event: content_block_delta
data: {"type": "content_block_delta","index": 0,"delta": {"type": "text_delta", "text": "ello frien"}}
```

For placement, read `index`. Each streamed content block has one, and it equals the block's position in the `content` array of the final Message. The delta above updates the block at position 0.